# Choosing a model and settings for a spoken-script video in QuickDesign

The QuickDesign skill, part of the quickdesign plugin in the anthropics/claude-plugins-community GitHub repository, guides Claude through these decisions when it generates video with the QuickDesign CLI.

**Does the video have a spoken script?** If so, use Seedance 2.0 Reference-to-Video (R2V), slug `seedance-2.0-r2v`. The skill lists it under category `video_generate`, provider fal or kie, with status primary. It is the default for UGC (user-generated-content style clips), talking avatars, promos, explainers and multi-scene ads, whether they have one segment or several.

**Is there a reason to use something else?** Only two reasons count. The user may opt in explicitly, with words such as "use Sora 2" or "use Kling", or R2V may no longer be in the model registry.

**Is the script very short?** That changes nothing. Claude should not drop to `seedance-2.0-i2v` on the grounds that the script is "short enough". The skill says R2V handles a 4–15 second single shot as well as it handles multi-segment work, with strictly more capability.

**How long should each segment be?** Seedance 2.0 R2V takes any whole number of seconds from 4 to 15, or `auto`. Durations are not rounded to 5, 10 or 15, so pick the tightest value that fits the segment's script.

**Which frame shape?** The aspect ratios are `9:16`, `16:9`, `1:1`, `4:3`, `3:4` and `21:9`.

**Which resolution?** The options are `480p`, `720p` and `1080p`. For all UGC the skill defaults to `1080p`. It notes that `720p` is meaningfully cheaper but soft on faces.